Maps and image search results, part of Claude's visual and interactive content, are enabled by default on Claude Team plans. A Team organization has these features available from the start, with no setting to switch on first. While they are active, some data is shared with third-party services: Google Maps powers maps content, and Bing Image Search powers image results.